**`versions.data[1]` in a memory version listing (Python)**

`versions.data[1]` is the second most recent version in the result of a Claude Managed Agents memory version listing (beta), because `client.beta.memory_stores.memory_versions.list()` orders history newest first.

```python
versions = client.beta.memory_stores.memory_versions.list(
    store.id,
    memory_id=mem.id,
)
version_id = versions.data[1].id
```

Here `memory_id=mem.id` restricts the history to the single memory `mem`. Calling `client.beta.memory_stores.memory_versions.list(store.id)` without that argument returns version history for the whole store, in the same newest-first order.